**`compact_20260112` (beta Messages API context edit)**

`compact_20260112` is an edit type for the `context_management.edits` array of the beta Claude Messages API (`POST /v1/messages`). It automatically compacts older context once the configured trigger threshold is reached. The optional `trigger` field sets that threshold as an `input_tokens` trigger, and it defaults to 150000 input tokens when omitted. This fragment of a request body states the default explicitly:

```json
{
  "context_management": {
    "edits": [
      {
        "type": "compact_20260112",
        "trigger": {"type": "input_tokens", "value": 150000}
      }
    ]
  }
}
```